**Claude Cowork deck quality depends on access**

Claude Cowork's output, when it builds a deck from a user's tools, is mostly determined by what Claude is allowed to read. One more connected source usually improves the deck more than another rewrite of the prompt. Setup time is therefore best spent on access: the channels where the quarter was discussed, the folder with the finance report, and the dashboards that should be checked.